Podcast hosts using a show-notes generator want the write-up on screen before they leave the studio. The developer calls the Messages API on the Claude API and is free to pick any model that can produce text more quickly.

Fast mode suits the job: the same model runs with a faster inference configuration, for up to 2.5x higher output tokens per second at premium pricing. For this platform and API, it is available on Claude Fable 5.2, Claude Mythos 5.2 and Claude Opus 5.5. Claude Opus 5 has it in research preview, which requires contacting your account manager and sending the `fast-mode-2026-02-01` beta header.

With Claude Fable 5.2 in the Python SDK:

```python
client = anthropic.Anthropic()

response = client.messages.create(
    model="claude-fable-5-2",
    max_tokens=4096,
    speed="fast",
    messages=[{"role": "user", "content": "Write show notes for this episode"}],
)
```